# Arithmetic Exercise: Pricing One Three-Request Task

A support assistant built on the Claude API resolves one ticket in three requests to a single model and logs the `usage` object of each. The token counts below are illustrative.

| Request | Regular input | Cache write, 5-minute | Cache write, 1-hour | Cache read | Output |
|---|---|---|---|---|---|
| 1 | 2,000 | 8,000 | 4,000 | 0 | 400 |
| 2 | 500 | 0 | 0 | 12,000 | 600 |
| 3 | 500 | 0 | 0 | 12,000 | 500 |
| Task | 3,000 | 8,000 | 4,000 | 24,000 | 1,500 |

**Problem.** Express the cost of the task, where P is the input price per token, O is the output price per token, and r is the cache-read fraction of base input.

**Solution.** The unit is the completed task, so the calculation uses the last row and not any single request. Prompt cache writes cost more than regular input: 1.25x for the 5-minute duration and 2x for the 1-hour duration.

- Regular input: 3,000 P
- 5-minute writes: 8,000 x 1.25 = 10,000 P
- 1-hour writes: 4,000 x 2 = 8,000 P
- Cache reads: 24,000 r P
- Output: 1,500 O

The total is (21,000 + 24,000 r) P + 1,500 O.

**Why symbols remain.** The fraction r differs by model, so no one value serves every calculation. P, O, r, and the write multipliers are all taken from the pricing page when rates are fetched, not from memory.

**Extension.** This rollup of existing logs is a free baseline. If the same API key also serves a nightly job, its tasks form a separate traffic class (a distinct workload) and get their own figure, because an average over both is meaningless.